Snow is falling, and the agent that drafts plow routes for a small town has stopped producing output. Its developer wants to know whether it is waiting on a human, without scrolling through hundreds of entries.

In Claude Managed Agents (beta), each session has a list of events, and one request returns the relevant one. List the session's events with these parameters:

| Parameter | Value |
| --- | --- |
| `types` | `session.status_idle` |
| `order` | `desc` |
| `limit` | `1` |

The filter keeps only idle events, descending order puts the latest first, and the limit returns just that event. Read its `stop_reason.type`. A value of `requires_action` means the session is waiting on you, and `stop_reason.event_ids` lists the specific events it is waiting on. Those are the tool calls the developer answers.